A long chat that began with Claude thinking may save less than expected when reasoning is switched off late. Any thinking blocks carried over from previous turns still count as billed input, and the conversation's cached messages stop hitting the cache at the switch. Both effects on the Messages API follow from a mid-conversation change to `thinking.type`, the field that takes `"disabled"` or `"between_tools"` on models that accept one of them.